# Troubleshooting `managedMcpServers` entries in Claude Desktop on 3P

The `managedMcpServers` key defines MCP servers for Claude Desktop on 3P. An entry can name a `headersHelper` script that prints auth headers, and it can carry `platformOverrides` with settings for individual operating systems.

**The helper setting is not taking effect.** Find out how the value reached the device. A `headersHelper` or `headersHelperArgs` value that comes from a bootstrap server, a server that returns configuration to the app, waits for the user's approval. That wait is skipped when machine-scoped device management set the bootstrap server's address, and the `trustBootstrapDelivery` key overrides the default. No approval is involved for values from an MDM profile, the local configuration file or the Enterprise Admin Console.

**The helper receives no arguments on some machines.** Those devices may run a version that does not know `headersHelperArgs`, and such a version passes nothing. Have the script fail when a needed argument is missing.

**A server is gone on every operating system.** Inspect all three children of `platformOverrides`: `win32`, `darwin` and `linux`. An error under any one of them drops the server everywhere, so a mistake in the Linux block also removes it from Macs and Windows PCs.

**Part of a list or map disappeared on one operating system.** An override replaces a list or map whole and does not merge it with the entry's. Only settings omitted from the override keep the entry's value.

**Overrides are ignored, or a local server is missing.** Older versions disregard `platformOverrides` and use the entry's values. Those versions, and some later ones, also drop a local entry that lacks its own `command`. Put the Windows values in the entry itself until every device is updated.